The Activity Feed in Anthropic's Compliance API leaves out two pieces of information about Security posture. It does not record each time the Security posture page is turned off or on, so a detection rule should not be relied on to catch that. It also does not record which kind of control an attestation is for: automatic, manual, or information-only.